A VP of customer success once lost a renewal that every usage chart had marked as safe. She wonders whether an agent reviewing accounts would be fooled by good numbers in the same way.

The account-intelligence breakout of the Claude Agent SDK workshop (anthropics/agent-sdk-workshop, built on the Python SDK) lets her test that with mock data. Account A-2201 looks healthy on usage metrics, but its executive sponsor just left. The churn-signals knowledge base flags this.

What the agent concludes is meant to depend on how she prompts it. A lazy prompt arrives at "easy renewal." A thorough prompt arrives at "find a new champion first." She writes no code for the exercise. She asks about A-2201, reads the verdict, and, if it says the renewal is easy, rewrites the prompt so that the agent looks past usage metrics to churn signals.